**Q: One of our models rejects requests that force it to use a particular tool. Does the self-hosted Claude Managed Agents server send those on every tool call, and can I stop it?**

It sends them in one narrow case only. The server forces a model to call one tool solely to run a `web_search` or `web_fetch` call.

You control this per model with `forced_tool_choice_supported`, a field in that model's entry under `models.settings` in the server's settings file. The field states whether the model accepts a request that forces it to call one tool. Set it to `false` for the model in question, and the server never forces a tool on that model. Restart your servers after editing the file so the change takes effect.